**`classic.Stop` in a Claude Code mod**

`classic.Stop` lets a Claude Code mod handle `Stop`, the settings hook event that fires when Claude finishes responding. The JavaScript hook below logs the transcript file's path as a dim line in the transcript. Because it returns `next(e)`, `Stop` hooks in settings files still run and the turn ends as it otherwise would. The built-in guard skips `classic.` hooks by default in a mod you install on a Team or Enterprise login or a managed machine.

```javascript
on('classic.Stop', async ($, e, next) => {
  $.ui.log('Transcript saved at ' + e.transcript_path)
  return next(e)
})
```